`webhooks-2026-10-07` is the beta header for organization webhooks on Claude Platform. Organization webhooks let you register URLs where Anthropic sends events about your organization, such as a failing customer-managed encryption key. The feature has beta status, and the platform it supports is the Claude API, where it is also in beta. Its endpoints are managed under `/v1/organizations/webhooks` in the Admin API.